**I think Zoom Events lets me set registration questions both for the whole event and for a particular ticket type. Can you confirm, and where would I look in the API?**

Confirmed: the Zoom Events API exposes registration questions at both levels, and it groups them under the Ticket Types tag. At each level, GET lists the questions and PUT updates them.

The event-wide path is:

```
/zoom_events/events/{eventId}/questions
```

Its operations are `getRegistrationQuestionsForEvent` (GET) and `updateRegistrationQuestionsForEvent` (PUT).

For one ticket type, the path adds the ticket type ID:

```
/zoom_events/events/{eventId}/ticket_types/{ticketTypeId}/questions
```

Here the GET is `getRegistrationQuestionsForTicketType` and the PUT is `updateRegistrationQuestionsForTicketType`. The event-level pair is filed under Ticket Types even though its path has no `ticket_types` segment.